`agent.thinking` is an event in a Claude Managed Agents session. Its job is to signal progress. Despite its name, the event holds no thinking text, so an application that listens for it learns that the agent is making progress but receives none of Claude's reasoning. Code that tries to read, log or display reasoning from `agent.thinking` has nothing to extract.